A subtitle-cleanup service receives requests that never look alike: one editor wants timestamps shifted, another wants two files merged. The developer's workaround is a hand-written cycle that asks a model what to do, runs a step, reports back and asks again.

Claude Managed Agents (beta) takes over that cycle, which is called the agent loop. After a user event reaches the session, the platform runs the loop and Claude, here `claude-opus-5-6`, determines from the message which tools to use. The developer's job is to declare which tools exist, as in this Python SDK call:

```python
from anthropic import Anthropic

client = Anthropic()

agent = client.beta.agents.create(
    name="Subtitle Fixer",
    model="claude-opus-5-6",
    system="You repair and reformat subtitle files.",
    tools=[
        {
            "type": "agent_toolset_20260401",
            "configs": [
                {"name": "web_search", "enabled": False},
                {"name": "web_fetch", "enabled": False},
            ],
        },
    ],
)
```

`agent_toolset_20260401` enables the prebuilt tools, including bash and file operations. The web tools are off because an agent should get only the tools it needs.